**My log shows the JSON below on a successful call to Claude Haiku 5.5. Does it mean the API removed that thinking block?**

```json
{
  "input_transformations": [
    {
      "type": "thinking_mismatch_allowed",
      "path": "messages.1.content.0",
      "reason": "prefix_binding_mismatch"
    }
  ]
}
```

It means the opposite: the block was let through. A `thinking_mismatch_allowed` entry identifies a thinking block that failed the Claude API's prefix check, which compares what precedes a block with what its signature recorded, and still reached Claude. Here the entry names the block at `messages.1.content.0`, with the reason `prefix_binding_mismatch`. Every such block gets its own entry, so one entry means one block.

The array comes from the `thinking-binding-controls-2026-08-01` beta header. You were billed for that block, and Claude Haiku 5.5 worked from reasoning about content that has since changed.